# A Tour of the Matter Folders in claude-for-legal's product-legal Plugin

The `matter-workspace` skill in Anthropic's product-legal plugin keeps each client matter in its own folder. All matter data sits under this tree:

```
~/.claude/plugins/config/claude-for-legal/product-legal/
├── CLAUDE.md
└── matters/
    ├── <slug>/
    │   ├── matter.md
    │   ├── history.md
    │   ├── notes.md
    │   └── outputs/
    └── _archived/
        └── <slug>/
```

**`<slug>/`** is named in lowercase with hyphens, as in `acme-msa-2026` or `vendor-xyz-nda`. Before creating one, the `new` subcommand looks in both `matters/` and `matters/_archived/`, and a name already in use prompts a request for a different slug.

**`matter.md`** records the client, counterparty, matter type, key facts and overrides. It is written from a template once the intake interview ends.

**`history.md`** is a dated log of events, decisions, drafts and reviews. A new matter's log begins with one "Opened" entry, and the close date is logged here too.

**`notes.md`** holds free-form working notes and starts out empty.

**`outputs/`** is an optional subfolder for skill outputs that belong to the matter.

A freshly created folder is not yet the active matter: the skill has Claude ask whether to run `/product-legal:matter-workspace switch <slug>` instead of switching on its own.

**`_archived/`** receives closed matters. Running `/product-legal:matter-workspace close <slug>` moves `matters/<slug>/` to `matters/_archived/<slug>/` and never deletes it, so the matter remains readable, though not active, for retention and conflicts purposes. If the same slug appears among both archived and active matters, the archived one is preserved under `_archived/<slug>/`.